**Claude Sonnet 5 as the model you are leaving for Claude Sonnet 5.6**

Claude Sonnet 5 has four model-specific items on its way to Claude Sonnet 5.6, on top of the steps common to all migrations. First, forced tool use, which returns errors on Claude Sonnet 5.6, gives way to `auto` with strict tools. Second, an advisor that the new model rejects needs a replacement, and advice comes back encrypted. Third, batch requests are held to 128,000 output tokens. Fourth, stored conversations are replayed through the account that produced them.